**Picking up a failed or stopped Claude Code workflow**

A Claude Code workflow that failed partway, or that you halted yourself, does not have to be repeated in full. Since version 2.1.345 (December 10, 2026) it can be resumed, and any agent that had completed its work is not run a second time. To do this, open `/workflows` and press the `p` key.